Over-elaboration is a tendency of Claude Fable 5 when no instruction steers it, and it is more pronounced at higher effort settings. The model can survey options it will not pursue, explain root causes at length, produce heavily structured PR descriptions, or write comments that narrate what the next line does. A short brevity instruction handles all of these as effectively as a prompt that lists each pattern.